**Q: When I update an Asana project, I have to send the whole project object back or I'll lose fields, correct?**

That's mistaken. The endpoint reference in the asana-api skill (anthropics/claude-tag-plugins) says that `PUT /projects/{project_gid}` in the Asana REST API should send only the changed fields, placed under `data`. The other project calls work as follows. `GET /projects` lists projects by `workspace` or `team` and takes a boolean `archived` parameter. `POST /projects` creates a project, with the body `data` fields `name`, `workspace` (or `team`), `notes`, `public`, `color` and `default_view`. `DELETE /projects/{project_gid}` deletes the project.